`await browser.close()` shuts down a browser driver in Anthropic's TypeScript SDK, and your code has to call it, because the tool runner never closes the beta browser toolset. Putting it in `finally` covers the end of the work:

```typescript
const browser = new ExampleBrowser(); // made-up provider's driver
try {
  // one or more tool runner runs with tools: [browser]
} finally {
  await browser.close();
}
```

Since the runner leaves it open, the same instance can serve several runs first. Python code can use a `with` block for this.